A ferry operator's timetable agent is being brought back from a backup that predates an encryption key rotation. The old server's log says `sealed under a different encryption key`.

Self-hosted Claude Managed Agents needs both keys from the rotation in this case. For a restore, the current-key variable takes the newest encryption key, and the retiring-keys variable takes the key that the server had when the backup was taken:

```text
CMA_STORE__CREDENTIALS_ENCRYPTION_KEY=<newest key>
CMA_STORE__CREDENTIALS_ENCRYPTION_KEYS_RETIRING=<key in use when the backup was taken>
```

Where the values go depends on the deployment. On Kubernetes, they belong in the `cma-server-keys` Secret. On Docker Compose, they belong in the old release's `.env`. The ferry operator uses Compose, so its engineer edits the old `.env` and starts the old server again.